**The registry is right, but the chosen program isn't used**

Dmitri has put the path of Git for Windows' `ssh.exe` in the registry of every engineering laptop. His company also delivers Claude Desktop's configuration from a bootstrap server, whose response mentions only the transport setting. Claude Desktop behaves as though he had never picked a client.

An available bootstrap response replaces both registry values, even if it leaves the keys out, so a response without `sshClientPath` cancels the choice of client. Dmitri makes the server return both `sshClientPath` and `sshTransport` (set to `system-openssh`) to Windows devices. He keeps those values away from macOS and Linux devices, where a Windows path makes SSH connections fail. Claude Desktop 4.29.0 or later flags an omitted key that the registry sets by writing `the device profile sets` and the key's name to `ssh.log`.